**Zoom Video SDK session: what's the correct call order, start to finish?**

The session lifecycle reference in the partner-built Zoom plugin, in Anthropic's knowledge-work-plugins repository, gives six steps as the canonical order for a Zoom Video SDK session:

1. Create the client.
2. Call `init`.
3. Call `join`.
4. Get the stream with `getMediaStream`, after joining.
5. Start audio and video, and render based on events.
6. Leave the session and clean up.

Step 4 has to wait for step 3: on Web, `client.getMediaStream()` is only valid after `join`. The same reference attributes many "video not showing" and "audio not starting" threads to APIs being called in the wrong order.